Kwame is building an internal dashboard of agent settings for a travel company. He has left room for a sub-table of options on temporary, unsaved helper agents, and he cannot find any fields to fill it.

There are none to find. In the `anthropic_beta_agent` data source of the Anthropic Terraform provider (public beta), `inline_agents` appears twice inside `multiagent.multiagent_20261001`: under `subagents.enabled` and under `workflows.enabled`. Inline agents are agents that are not saved. In both places, `inline_agents` consists of a `disabled` nested block and an `enabled` nested block, and neither block has any attributes. The setting says only whether inline agents can be defined.

```hcl
data "anthropic_beta_agent" "trips" {
  agent_id = var.agent_id
}

output "subagent_inline" {
  value = data.anthropic_beta_agent.trips.multiagent.multiagent_20261001.subagents.enabled.inline_agents
}

output "workflow_inline" {
  value = data.anthropic_beta_agent.trips.multiagent.multiagent_20261001.workflows.enabled.inline_agents
}
```

Kwame replaces the sub-table with two status columns, one for session threads and one for workflow plans.